Agnieszka, a developer in Kraków, thinks through problems fastest when she talks them over in Polish. With Claude Code she had been typing her prompts instead, assuming that speaking to it in her own language wasn't possible.

Voice input in Claude Code covers Polish as of version 2.1.69 (March 5, 2026). That release added speech-to-text (STT) support, meaning the conversion of spoken words into text, for 10 new languages, which brought the total to 20. The ten additions were Russian, Polish, Turkish, Dutch, Ukrainian, Greek, Czech, Danish, Swedish and Norwegian.

A teammate in Prague who prefers Czech or a contractor in Oslo who speaks Norwegian is covered by the same release. Before relying on it, Agnieszka can run `claude --version` to check that she is on 2.1.69 or later.